A marketing manager asks Claude for campaign numbers from the company's cloud account. It worked an hour ago and nobody changed a setting, but now Claude reports HTTP 503: "credential injection temporarily unavailable; retry the request".

In Claude Tag's federated agent access, Claude's identity token is presented to a cloud provider or authorization server in exchange for access. This reason, or "injection capacity exceeded; retry the request", means that something was briefly unavailable. The possible causes are:

* Anthropic's identity service, the cloud provider's token exchange, or the authorization server answered with a server error (5xx) or 429, or timed out.
* A failure moments earlier is still being backed off.
* The organization reached its limit on new identity tokens.

Her first step is to ask Claude to retry after a minute.